**Q: I've been in the same Claude Code session all afternoon and I'm nervous it's about to run out of room. Do I have to watch the context window and tidy things up myself before it overflows?**

You don't have to. Claude Code compacts the conversation automatically before the context window fills. The context window is the limited space that holds your conversation, and compaction condenses the conversation so that it continues to fit.

The purpose is to keep a long session going without you managing it. Automatic compaction is one of Claude Code's defaults, so it needs no setup, and you can keep working in the same session.